**The Unleash Feature Flags plugin for Claude Code**

Unleash Feature Flags is a plugin in the Claude marketplace that brings Unleash feature management to Claude Code. A feature flag is a switch that code is placed behind so that the code can be turned on or off, and Unleash is the system in which the plugin manages those flags.

The plugin is organized around the full lifecycle of a flag. Its skills cover evaluating risk, creating and wrapping flags, planning rollouts, cleaning up stale flags, and migrating flags from GitLab.

Three components make up the package. Two are skills, named `featureops` and `migrate-gitlab-flags`. The third is a bundled Unleash MCP (Model Context Protocol) server, which backs the skills and runs on the user's own computer.

Most of the lifecycle falls to `featureops`, the skill that manages feature flags with Unleash. Its work can be read in the order of a flag's life:

1. It evaluates whether a code change needs a flag.
2. It creates flags with consistent naming.
3. It wraps code behind flags.
4. It plans progressive rollouts.
5. It cleans up stale flags.

The first of these tasks comes before any flag exists, since the question is whether the change calls for one, and the last deals with flags that have gone stale. The remaining part of the lifecycle, migration from GitLab, belongs to the second skill, `migrate-gitlab-flags`.